**If cloud sessions have no retention timer, why did some vanish when old chats expired?**

We set a custom conversation retention period in Claude Enterprise, and several remote sessions left the Compliance API along with the chats.

**Answer:** Having no default retention period doesn't make remote session transcripts, such as Cowork in the cloud, permanent. A cloud session that Claude starts from a chat is deleted together with that chat. This applies when your organization's custom conversation retention period is what deletes the chat, which matches what you saw. Scheduled tasks work similarly: deleting a task also deletes the sessions that its runs started. Deleted sessions can't be recovered through the Compliance API, so export the ones you must keep regularly.